Before approving a new tool for her team, an engineering manager asks a simple question: what exactly comes in the box? She is looking at Kane CLI Agent Tests, a Claude marketplace plugin of testing skills for a coding agent.

The plugin includes five skills, each tied to a kind of request:

- `scaffold-agent-tests` handles setting up or planning agent, end-to-end or Kane tests for the app.
- `kane-write-e2e` writes end-to-end, UI or browser tests for approved acceptance criteria.
- `run-kane-tests` runs or verifies tests.
- `kane-failure-triage` deals with failing or flaky tests and the red builds they cause.
- `kane-pr-evidence` writes a short Tested section when tests were run in the session.

Each skill's description opens with "Use only when the user asks," so her developers trigger a skill by making the matching request.